**`kyc-doc-parse` skill**

`kyc-doc-parse` is one of two skills in Operations, a plugin in the Claude marketplace. It takes an investor or client onboarding packet and parses it into structured KYC (know your customer) fields. According to the plugin's listing, those fields are identity, ownership, control, source of funds, and document inventory. The listing says to use the skill as the first step of KYC screening.